**One of my tools takes ages to finish, and the whole conversation sits idle meanwhile. Can Claude carry on with something else on the Messages API?**

Async tools, launched on the Messages API on December 9, 2026, handle this. The flow has three parts:

1. Your application answers the slow tool call right away with a `tool_result` block whose `status` is `"running"`.
2. Claude keeps working in the meantime.
3. You send the tool's result when it's ready.

Also declare the wait tool in `tools`. Claude calls it when it has nothing else to do or say until a result arrives. Support depends on the platform and the model. On the Claude API, the Models API reports it as `capabilities.async_tools.supported`.